Reconciling the month's charges, a bike-share company finds that its station-outage summarizer was billed for more tokens than the in-house estimator predicted. The estimator was calibrated on Claude Sonnet 4.6, and the summarizer now runs on Claude Fable 5.1.

The bill follows the newer model's way of counting. On Claude Fable 5, 5.1 and 5.2 and Claude Mythos 5, 5.1 and 5.2, usage and billing reflect the tokenizer introduced with Claude Opus 4.7. That tokenizer splits the same text into roughly 30 percent more tokens than models before Opus 4.7 do, and the exact gap depends on the content.

Claude's token counting endpoint can replace the home-made estimator. With the Python SDK, the developer calls `client.messages.count_tokens` with `model="claude-fable-5-1"` and the summarizer's messages, then reads `input_tokens` in the response. The value is an estimate, so actual input tokens at message creation might differ by a small amount.